At a furniture marketplace, a developer gets a ticket asking for a second collector. The security team wants a record whenever a colleague marks a recommended Claude setting as an accepted risk. The company's existing collector already copies everything from the Compliance API Activity Feed into its SIEM (security information and event management system).

A second collector is probably unnecessary. Those records are Security posture activities, with type `org_security_control_attestation_updated`, and they arrive through the same endpoint, `GET /v1/compliance/activities`. An integration that reads the whole feed already receives them.

The exception is filtering. If the collector sends an `activity_types[]` filter that leaves this type out, the activities never reach it, so the developer should inspect the query string first. The organization must also be one that has these activities, and the feed holds none until someone makes or changes an attestation, a person's recorded statement about a security control.